`broker` is one of two values for `inferenceVertexWorkforceAuthFlow` in Claude Desktop on 3P (since 1.25927.0). It runs Workforce Identity sign-in through Web Account Manager on Windows or Company Portal on macOS, and it does not work on Linux. It can satisfy Conditional Access device and token-protection policies. The value requires Microsoft Entra ID: set `issuer` in `inferenceVertexWorkforceOidc` to `https://login.microsoftonline.com/{tenant-id}/v2.0`, and add the broker's redirect URIs to the Entra ID application registration.